An auto shop uses Claude to explain repair estimates to customers in plain language. Before each experiment, the developer copies the prompt to a desktop folder as `prompt_old.md`, and the test report never picks those copies up.

The claude-api skill's eval report builder expects a fixed naming pattern and location. In any non-baseline variant (a tested version in a directory named `v1`, `v2` and so on), every edited file gets two snapshots dropped into the variant directory: the before version as `<name>.before.<ext>` and the after version as `<name>.<ext>`.

If the developer edits `prompt.md` and `tools.json` for `v2`, the directory gains:

```
v2/prompt.before.md
v2/prompt.md
v2/tools.before.json
v2/tools.json
```

These pairs feed the cumulative vs-baseline diff. Without them that diff is missing, and the builder gives no error about it.